Reliable closing of the response is the reason that streaming an HTTP body by hand in the Anthropic Python SDK requires a context manager. If you want to walk through the body of a Claude API response one line at a time, open the call with `with ... as response:` and run the loop inside that block. The property that provides this form of a method is `.with_streaming_response`.

```python
with client.messages.with_streaming_response.create(
    max_tokens=1024,
    messages=[{"role": "user", "content": "Write a short poem"}],
    model="claude-opus-5-6",
) as response:
    for line in response.iter_lines():
        print(line)
```